**App Attest plus a Claude Fable model: allowed? Any catch?**

It's allowed. On January 5, 2027, iOS and macOS apps that use App Attest became able to call Claude Fable models, and Claude Opus 5.6 along with them.

The catch is data retention. Claude Opus 5.6 and Claude Fable models require 30-day data retention. If your iOS or macOS app uses one of these models, check the app's App Store privacy details. That check applies whichever of them you pick, since the 30-day requirement covers the Fable models and Claude Opus 5.6 alike.